An analyst at a small retailer has an internal Ruby tool built on a prerelease copy of Anthropic's library, version 0.1.0-beta.7. She wants to upload sales spreadsheets, have Claude run calculations on them, and connect it to an outside tool server. None of that appears in her installed version.

All three needs point to one release. Version 1.1.0 of the Anthropic Ruby SDK (anthropic-sdk-ruby), published on 2025-05-22, added the Files API, the code execution tool and the MCP connector, along with the Claude 4 models. The Files API fits the uploads, the code execution tool fits the calculations, and the MCP connector fits the outside server.

She should move to 1.1.0 or later. The Files API reached general availability afterward, in version 1.64.0 (2026-08-19).